With only a document and a list of topics supplied, Anthropic's Python summarization example runs on Claude Opus 5.6 with `max_tokens` at 16000, because `model="claude-opus-5-6"` and `max_tokens=16000` are the default values. The string that comes back is taken from the earliest block of `response.content` whose `type` equals `"text"`, selected with `next(block.text for block in response.content if block.type == "text")`. The function that does this is `summarize_document()`:

```python
sublease_summary = summarize_document(document_text, details_to_extract)
print(sublease_summary)
```